**`agent.thread_message_sent` is never previewed**

`agent.thread_message_sent` is the event that carries a subagent's reply to its coordinator in a Claude Managed Agents (beta) multiagent session, and it gets no live preview. Previews, the deltas streamed during generation after an `event_deltas[]` opt-in, cover plain assistant text only. As a result, a worker whose sole output is its report to the coordinator streams no deltas at all, even when the client has opted in correctly on the right thread.